**Will uninstalling an app I made from a Claude artifact delete the artifact? And how do I do it?**

The artifact is kept. Uninstalling removes the permissions you allowed but doesn't delete the artifact. In Claude Desktop, where Install as app is in beta, go to File > Apps, select the app, and select "Uninstall."

On macOS the app moves to the Trash, and on Windows its shortcuts are removed. If you kept it in the Dock or pinned it to the taskbar or Start, remove it there yourself.

Claude usually offers to uninstall an app when you open it if its artifact was deleted, taken down, or is no longer shared with you.